**Q: Claude Managed Agents: what is it?**

It is a suite of composable APIs from Anthropic for building cloud-hosted agents and deploying them at scale. Rakuten, a global technology company with over 70 businesses, is one customer. Yusuke Kaji, Rakuten's General Manager of AI for Business, told Anthropic that Managed Agents handles scalability and reliability for the company's agents, and that it lets Rakuten scale safely without building agentic infrastructure itself. Anthropic's launch announcement for Claude Managed Agents carried the headline "Get to production 10x faster."